**Remove this scope in Claude Tag**

**Remove this scope** is an option in the **⋯** menu of a channel's page in Claude Tag. A scope holds a workspace's or channel's custom instructions, version setting, bundles, and access. When an Owner removes a channel's scope, Anthropic deletes the channel's sessions and transcripts recorded up to that moment, including threads still in progress, along with its memory, its routines, and the artifacts published from it. The Slack channel itself is unchanged.